**Q: Since memory stores have their own beta header, I should switch to `agent-memory-2026-07-22` when I create a session that uses one, right?**

No. In Claude Managed Agents, attaching a memory store is a session call, so it still uses `managed-agents-2026-04-01`. The `agent-memory-2026-07-22` header belongs to the public beta memory store calls, `client.beta.memory_stores.*`, where the SDK sets it for you. This Python example attaches a previously created `store` through the session's `resources[]`, which is possible only at session create time:

```python
session = client.beta.sessions.create(
    agent=agent.id,
    environment_id=environment.id,
    resources=[
        {"type": "memory_store", "memory_store_id": store.id}
    ],
)
```

Although the request names a memory store, it goes through `client.beta.sessions`. Also avoid sending both headers on a memory store request, which returns a 400.